`handlePhoneEvent` is the phone event handler in the partner-built Zoom plugin's Smart Embed postMessage Bridge Pattern example. It receives four Zoom Phone Smart Embed event types: `zp-call-ringing-event`, `zp-call-connected-event`, `zp-call-ended-event` and `zp-call-log-completed-event`. The `payload` is the posted message's data, and any other type reaches a default case that does nothing.

```javascript
switch (payload.type) {
  case 'zp-call-ringing-event':
  case 'zp-call-connected-event':
  case 'zp-call-ended-event':
  case 'zp-call-log-completed-event':
    handlePhoneEvent(payload);
    break;
  default:
    break;
}
```